**Migrating an agent whose sleep helper is named `wait`**

Long ago I gave our Claude agent a custom tool, `wait`, that sleeps between polls. I want to try async tools on the Messages API. Either my tool satisfies the requirement, or I list both side by side. Which is it?

**Answer:** Neither works. The wait tool for async tools is a specific entry:

```json
{ "type": "wait_20261101", "name": "wait" }
```

A custom tool that happens to be named `wait` doesn't count as that entry, and `tools` can't hold both. Because the wait tool's `name` is always `wait`, your custom tool is the one to change. If you still need it, give it another name, such as `sleep_between_polls`. Async tools need Claude Opus 4.8 or a newer model.